**Sending a user to a web page in the middle of a request**

Nadia's Model Context Protocol (MCP) server books meeting rooms. When a user must first link a calendar in the browser, her server raises error `-32042`, then sends a "finished" notification afterwards. She is porting it to the newest protocol revision and cannot find either piece.

Her flow is URL mode elicitation, in which a server asks the user to complete an interaction outside the MCP connection. The 2026-07-28 revision of the MCP specification removed three parts of it that 2025-11-25 had introduced (SEP-2322):

- `URLElicitationRequiredError` (`-32042`)
- the `notifications/elicitation/complete` notification
- the `elicitationId` field of URL mode elicitation requests

Servers return an `InputRequiredResult` instead of the error. It has `resultType: "input_required"`, and its `inputRequests` field carries the requests for the information still needed. Nadia deletes the three removed pieces and returns that result.